**429s while downloading flagged messages**

*My script loops over every message in a Safety Case on Claude Platform on AWS and starts getting 429 partway through. What's the cap?*

It's 40 message reads per minute. On Claude Platform on AWS, and equally on Claude Models on Google Cloud (Anthropic managed), the beta Safety Cases API lets your organization send that many, and reads beyond the limit return a 429 error. The limit belongs to the organization, so keep the combined rate of all your scripts at 40 per minute or lower. Pace the loop, but still start it as soon as the Safety Case arrives. Flagged messages expire at most 28 days after their own `created_at`, and they can become unreadable sooner.